Trace context injection is how PHP code that does not use the Anthropic SDK ties Claude API spans into its own OpenTelemetry trace. The trace context identifies the span that is currently active, and injecting it means writing it into the headers of the outgoing request. OpenTelemetry's `TraceContextPropagator` does the writing:

```php
use OpenTelemetry\API\Trace\Propagation\TraceContextPropagator;

TraceContextPropagator::getInstance()->inject($headers);
```

Here `$headers` holds the headers of the request bound for the Claude API. The technique applies to raw HTTP requests and equally to requests sent through some other client.